**Objects that still name a `v1alpha1` owner**

Deleting a sandbox should also clear its volumes and Secrets, which requires their owner references to carry the new Agent Sandbox API version. In each environment's namespace, find PVCs, Secrets, pods and Services whose first owner reference has `agents.x-k8s.io/v1alpha1`, and patch each one:

```bash
kubectl -n cma patch "$object" --type=json -p '[{"op":"replace","path":"/metadata/ownerReferences/0/apiVersion","value":"agents.x-k8s.io/v1beta1"}]'
```

Where an admission policy blocks Secret edits, leave Secrets out. Afterwards, whenever a pre-move sandbox is deleted, remove the Secrets whose names start with `<sandbox-name>-nonce`, or its session can't get a new sandbox. This is step 6 of the self-hosted Claude Managed Agents move to `v1beta1` on GKE.